**Designer here. Our consent page for the Claude connector just says "Allow access?" with two buttons. What text is missing?**

Three details are missing. In sign-up with Claude from a connector, which is in beta, the permission screen (the page where a person lets an OAuth client such as Claude access their account with you) has to display:

* the name of the client that is asking
* the host of that client's `redirect_uri`
* the email address of the person's account with your product

The screen is the person's chance to see who wants access, in case the client isn't Claude. The email address handles a different risk: someone can trick a browser into logging in to the wrong account, for example with an emailed sign-in link, and seeing the address lets the person notice.